A data engineer, Ravi, has a pull request with a red check. He wants Claude to read the failed run itself so that he needn't paste logs.

The Claude Code GitHub Action (anthropics/claude-code-action) can access GitHub Actions workflow runs, job logs and test results on the PR where Claude is tagged. Enabling it takes two steps. First, Ravi adds `actions: read` to the workflow's permissions:

```yaml
permissions:
  contents: write
  pull-requests: write
  issues: write
  actions: read
```

Second, he gives the action the same permission through its `additional_permissions` input:

```yaml
- uses: anthropics/claude-code-action@v1
  with:
    additional_permissions: |
      actions: read
```

With both in place, Claude is able to analyze CI failures and help debug workflow issues on that PR.